**Will admins still be able to set up new Claude Tag channels after we go read-only?**

*Our team adds channels through the claude.ai admin screens fairly often, and I want to warn them if that stops.*

Warn them. With Claude Tag read-only mode on, a person can't set up or remove a channel in claude.ai's administrative settings, and can't disconnect a Slack workspace in claude.ai either. This applies even to organization owners. The mode is the organization setting that limits manual changes so that scripts or Terraform calling the Claude Tag API remain the main source of settings. Exceptions are listed in the Claude Tag read-only mode rules. The Claude Tag API is in beta, and only Claude Enterprise organizations have access to it.